# Decision Guide: What to Do After a canva-creator Campaign Is Staged

The worked example for canva-creator, a skill in Anthropic's small-business plugin, ends with Stage 4, in which Claude stages the campaign in HubSpot. What the owner does next depends on the type of calendar row.

**If the row is a social post and it looks right, no action is needed.** Claude has created a campaign with a name, start date and end date:

```
Campaign: "Bloom & Thread — Summer Linen 2026"
Start: Jun 2, 2026 | End: Jul 31, 2026
Campaign ID: 8a72c1f4...
```

The posts sit in a queue that shows scheduled time, channel, caption preview and status. The first entry is an Instagram post set for Jun 2, 10:00 AM ET, with the status SCHEDULED. Claude's final message says that posts will publish automatically on schedule.

**If a social post needs a change, edit or cancel it in HubSpot before it goes out.** The final message includes the HubSpot campaign link and states that any post can be cancelled or edited there ahead of publication. It also asks the owner whether anything should change before the work is done.

**If the row is marked "Email (text)", the owner sends it.** Such rows bypass Canva altogether, and Claude writes their subject, preheader and body as plain prose during Stage 3, when captions are drafted. The skill does not stage emails directly, so the owner copies the text into their own email tool when they are ready to send. According to the example's handoff message, this arrangement lets the owner preview the formatting in their sending platform first.